A real estate agent starts researching comparable listings on his office computer, then drives to a showing and wants to keep going from his phone in the car park. Whether that works depends on where the session is kept. Claude Cowork sessions live with his account, not on one particular device. Since the Claude in Chrome side panel runs as a Claude Cowork session, the research he began in the browser at his desk is tied to his account and can be picked up later somewhere else, such as the Claude mobile app. He signs in, opens the same session, and continues from the point where he left the browser.